# Choosing Blocks for a Zoom Chatbot Message Card

Messages sent through Zoom's Chatbot API take a card-like JSON form commonly known as a "message card", according to the `team-chat` skill of the Zoom plugin for Claude. That plugin is partner-built and lives in the `anthropics/knowledge-work-plugins` repository on GitHub. A card's `content.body` is an array of blocks, and the kind of block to use follows from what needs to be shown.

| What the card should show | Block to use |
|---|---|
| Text | `message` |
| Key/value rows | `fields` |
| Buttons | `actions` |
| Images or links | `attachments` |

Consider a bot that announces a finished build. A sentence saying that the build completed is text, so it goes in a `message` block. The branch name and the duration, each paired with a label, are key/value rows and fit a `fields` block. A link to the build log calls for `attachments`, and a pair of buttons for approving or rejecting the build calls for `actions`.

Choosing `actions` brings one requirement with it. Among its common pitfalls, the skill states that buttons must include a `value` the app can route on once an interaction webhook arrives. In the build example, the approve button and the reject button each need a `value` so that the bot can tell the two interactions apart.

Whichever blocks are chosen, the skill recommends validating the payload before it is sent. Its reason is that many issues that look like "Zoom didn't render my card" turn out to be nothing more than invalid JSON shape.